**Q: The /brief answer in Cowork has citations on everything, so I can just forward its conclusion, can't I?**

Check it first, because you are the one signing the reply. The citations from the Legal plugin's `/brief` skill in Claude Cowork let you read the source behind the finding you plan to rely on. Four steps cover the part that matters:

1. Find what the question reopens. The brief lists the parts of your prior review it affects.
2. Click the citation on the claim you're relying on, which links back to its source section.
3. Read that line and confirm the brief quoted it correctly.
4. Make your call once you have read it yourself.